**Stopping everyone in an organization from using Code Mode**

An administrator who wants nobody in the organization to use Claude Code's experimental Code Mode, where Claude makes tool calls from JavaScript, needs one environment variable in the organization's policy:

```json
{
  "env": {
    "CLAUDE_CODE_EXPERIMENTAL_CODE_MODE": "0"
  }
}
```

The control works in one direction only, since enabling the feature for users from the same place isn't possible. This `env` block, which sets `CLAUDE_CODE_EXPERIMENTAL_CODE_MODE` to `0`, belongs in managed settings, and it should join any policy that is already deployed.